**`thinking.block_binding.prefix_mismatch_behavior` after an advisor change**

`thinking.block_binding.prefix_mismatch_behavior` belongs to the Claude API beta `thinking-binding-controls-2026-08-01`. Set to `"drop_block"`, it avoids the 400 that follows when the beta advisor tool is removed, or its `model` or `caching` is changed, in a conversation where the history-editing check is enforced. Such an edit invalidates the thinking blocks already in the history. The setting is needed from the edit onward: the editing request carries it, and so does each request that follows. Sending it once does not cover the rest of the conversation.